**Headless mode for CI**

*Q: Setting up CI and looking for Claude Code's headless mode. Also, those one-shot runs leave nothing behind, correct?*

A: Headless mode is the former name; it's now called non-interactive mode. Invoke it with `-p` or `--print`, and Claude Code executes one prompt and exits without opening an interactive prompt, which suits CI, scripts, and piping.

```bash
claude -p "Summarize the failing tests"
```

Your second assumption is wrong. The run is still saved as a resumable session unless you opt out:

```bash
claude -p "Summarize the failing tests" --no-session-persistence
```

If you'd prefer to do this from Python or TypeScript, the Agent SDK is the equivalent in those languages.